**Custom system prompt strings in the Claude Agent SDK**

A custom system prompt string is a prompt the developer writes, and the Claude Agent SDK sends only what that string contains. None of the content of the `claude_code` preset, the Claude Code CLI's prompt, comes along with it. The developer therefore takes responsibility for replacing the tool guidance and safety instructions that the agent still needs. A custom string is the right choice for an agent whose surface, identity or permission model differs from Claude Code's, and for a non-coding agent.